Should an outcome be defined while creating a session or sent once the session exists? In Claude Managed Agents (beta), the conditions for accepting the event are identical in both cases, so knowing the rules for an existing session covers the creation case too. To define the outcome up front, place a `user.define_outcome` event in the create request's `initial_events` array. A missing `rubric`, or a second event of that type in the array, produces a 400.